**Q: I searched a Claude feature's page for "bedrock-mantle" and got nothing. How do I tell whether the feature works on that endpoint?**

Look for the name "Amazon Bedrock" instead. To check a Claude Platform feature, find it in the Features overview, open its page, and read the Availability section. That section refers to the `bedrock-mantle` endpoint as Amazon Bedrock.

`bedrock-mantle` is the endpoint behind Claude in Amazon Bedrock, which serves the Messages API at `/anthropic/v1/messages` on AWS-managed infrastructure. This lookup is the way to check any feature that isn't already on the supported or unsupported lists for Claude in Amazon Bedrock, and whatever Availability says for Amazon Bedrock is the answer for your endpoint.